The termination-review skill in Anthropic's employment-legal plugin begins by telling Claude to load the plugin's configuration file:

```
~/.claude/plugins/config/claude-for-legal/employment-legal/CLAUDE.md
```

From that file Claude is to take the termination review triggers, high-risk flags, severance practice and jurisdiction rules. The instructions then have Claude walk the checklist and check every high-risk flag, determine final pay timing for the employee's jurisdiction, and handle severance and release if those apply to the termination.